Slide-deck drafts in a sales-enablement tool are judged against a checklist of what "done" means. Today the developer creates the agent job first and sends that checklist in a second request. She would like to move it into the first call but worries that different rules apply there.

In Claude Managed Agents (beta), the checklist travels as a `user.define_outcome` event, and it is one of two event types, along with `user.message`, allowed in `initial_events`, the array passed when a session is created. A `user.define_outcome` event placed there is accepted under the same conditions as one sent to an existing session, so she has no second set of acceptance rules to learn.

Two create-time errors are worth checking for. The request returns 400 if the event has no `rubric`, and 400 if the list holds more than one `user.define_outcome` event. A non-empty list creates the session directly in `running` status.